**What the iOS Simulator pane can drive**

The iOS Simulator pane, a public beta feature of Claude Code Desktop on macOS, shows your app running in Apple's iOS Simulator beside the conversation. Claude's control through this pane is limited to simulated devices. A physical iPhone or iPad is beyond its reach. When the pane refers to a "device", it means a simulated one, which you manage in Device Hub on Xcode 27 or under **Window > Devices and Simulators** on Xcode 26 and earlier.